**Q: I have a nightly cleanup task in the Claude tab that deletes old files. A coworker got an "Allow for 30 days" button on the delete prompt, but I don't see it. Why not?**

In a Claude tab scheduled task in Claude Desktop on third-party (3P), that option has two conditions. It's offered only for a folder chosen on the task itself, and it isn't offered when the task's permission mode is **Auto**. Check both.

When it applies, the prompt that asks before Claude deletes files in a folder offers **Allow for 30 days**, or the number of days in your administrator's time limit. The approval covers that folder and its subfolders until the date shown.